Require SSO, when turned on in a Claude Team, Enterprise or Console organization, routes every sign-in option through single sign-on (SSO). If the SAML certificate or OpenID Connect client secret has already expired, no one in the organization can sign in to update it. The way back is to contact Support from an Owner's or Primary Owner's email address; Support helps restore access so an Owner can update the credential. Noting the expiry date in the Identity Provider and rotating ahead of time prevents the lockout.